**Plugin tool calls that run with no approval card**

A tool call that ran without any approval card in a third-party Claude Desktop deployment may have come from a plugin's own code, called a mod, rather than from Claude. Starting with v4.23118.1 on 2026-11-09, such calls went ahead wherever user approval or Auto mode had been the only barrier, connector tools lacking a `toolPolicy` entry among them. Setting a tool to `ask` caused a mod's calls to it to be refused.